**Q: My kid's teacher mentioned something called Sidekick on ClassDojo. Is that built on Claude, and what does it do for teachers?**

It is. Sidekick is ClassDojo's AI teaching assistant, and Claude powers it. In "Building AI agents for startups," dated November 3, 2025, Anthropic described ClassDojo as an education platform serving 45 million users across 90% of US elementary schools. The benefit Anthropic reported concerns administrative work: tasks that used to take a teacher 20–30 minutes per class roster were compressed to seconds. Anthropic listed it among its examples of AI agents eliminating busywork.